A résumé-formatting service sorts Claude's sandbox failures into support categories. Its developer wrote one handler that checks every failure for a missing file, and many tickets land in the wrong bucket.

The code execution tool has two sub-tools, and some error codes come from only one of them. `file_not_found` is specific to the text editor, `text_editor_code_execution`, and means that a view or edit operation targeted a file that doesn't exist. `output_file_too_large` is specific to the shell, `bash_code_execution`, and means that a command's output exceeded the maximum size. `invalid_tool_input` can come from either one and signals invalid parameters.

Routing should read the `error_code` field inside the tool result's `content`:

```json
{
  "type": "bash_code_execution_tool_result",
  "tool_use_id": "srvtoolu_01VfmxgZ46TiHbmXgy928hQR",
  "content": {
    "type": "bash_code_execution_tool_result_error",
    "error_code": "output_file_too_large"
  }
}
```